`role` is one of the values that Zoom Meeting SDK integrations generally use, alongside `meetingNumber`, a server-generated Meeting SDK signature and, if required, a passcode. The REST API skill of the Zoom plugin for Claude, a partner-built plugin in Anthropic's knowledge-work-plugins repository, gives two settings for it: `role` is 0 to join a meeting and 1 to start it.